An adoption lead needs to know how many different people used the support team's Claude project last quarter. One colleague there mostly starts routines and rarely types a message, and she is unsure whether he counts.

The `distinct_user_count` field of Get Project Usage, the beta Claude API endpoint `GET /v1/organizations/analytics/projects` (Claude Enterprise plan, `read:analytics` key scope, new projects experience), gives the number. A user has activity if they sent a message, or if a session or routine they started made a request to Claude, so her colleague is counted once his routine makes a request. A failed or cancelled request counts only if its list price is above zero.

With `date`, the count covers one day. For the quarter she sends `starting_date` and `ending_date`, and the field is recomputed as an exact distinct count over that window, never a sum of per-day values.